The owner of a bicycle repair shop wants Claude to gather complaints from his email. He suggests three search words that seem to cover everything: refund, cancel and unhappy.

Anthropic's Small Business plugin includes a skill called review-reputation, and its guidance names this exact Gmail search as the bad example when it is the only one used:

`refund cancel unhappy`

Those terms fall short because customers don't write in standard complaint keywords. A rider who had a terrible visit might never ask for a refund and might only say the repair took forever.

The skill tells Claude to use the full seed list, meaning the starting set of search terms, stored in the skill's `sources.md` file. That list includes phrasings like "took forever" and "never again," so the shop's search reaches messages that the owner's three words would pass over.